Priya manages IT for a logistics company. Every Monday she messages team leads to ask who actually used Claude last week, then types the answers into a spreadsheet. The replies arrive late and are mostly guesses.

The Claude API can answer this directly through the List User Activity endpoint, part of the beta organization analytics API. One call returns activity metrics for each user in the organization on a given day, with rows sorted by email address:

```http
GET /v1/organizations/analytics/users?date=2026-03-09
```

Large result sets come back in pages with cursor-based pagination: Priya's script passes each response's `next_page` value back as `page` to fetch the next batch. Her company needs to be on a Claude Enterprise plan, and the API key she uses must carry the `read:analytics` scope.